**Q: I'm new to paid search, so bear with me. Why was Google ad copy such a burden for Anthropic's Growth Marketing team?**

Volume, frequency and length limits all contributed. According to Anthropic's January 2026 article on its Growth Marketing team, Google's responsive search ads demand 15 unique headlines. That copy needs refreshing every few weeks, and each refresh has to maintain brand voice and convey value propositions. Austin Lau, the Anthropic growth marketer who later built a Claude Code workflow for this job, said that at his level of operation "you need to refresh your copy very, very frequently." He added that "the copy requirements for Google are less flexible due to the strict character counts."